**My harness appends a short text note next to the tool output in the same user message. Could that affect which thinking gets cleared?**

Yes. When the `clear_thinking_20251015` strategy of Claude API context editing (beta, header `context-management-2025-06-27`) counts `thinking_turns`, a user message continues the assistant turn in progress only if it holds nothing but `tool_result` blocks. Every other user message begins a new turn, and a message that mixes tool results with a text note falls into that second group.

The difference matters most at `keep: {"type": "thinking_turns", "value": 1}`, which is also what the strategy uses when `keep` is omitted. If a request ends with a message that begins a new turn, a value of 1 removes the thinking from all earlier assistant turns.